**Q: Which kinds of updates can I sign up for on an MCP listen stream, and what are the fields called?**

SEP-2575, a Final Model Context Protocol proposal created 2025-06-18, gives the `notifications` object of `subscriptions/listen` four optional fields:

- `toolsListChanged` is a boolean that enables `notifications/tools/list_changed`.
- `promptsListChanged` is a boolean that enables `notifications/prompts/list_changed`.
- `resourcesListChanged` is a boolean that enables `notifications/resources/list_changed`.
- `resourceSubscriptions` is an array of resource URI strings for `notifications/resources/updated`.

This value, for instance, asks only for tool and resource list changes:

```json
{
  "toolsListChanged": true,
  "resourcesListChanged": true
}
```

Anything you leave out is not sent. These fields reflect the accepted proposal, so confirm them in the current MCP specification.